**Premultiplied color in a mod's shader pass**

Premultiplied color is the format a shader pass returns in a Claude Code mod that animates a backdrop in the Desktop app's Code tab. A pass is the `picture(pixel => ...)` function from `claude-code/shader` that runs once per pixel. In this format, red, green and blue are each multiplied by alpha before the color is returned. The `Shader` element that runs the pass needs Claude Code v2.1.326 or later in the Code tab.

```typescript
const color = vec3(1, 0.45, 0)
const alpha = 0.7
return vec4(color * alpha, alpha)
```